A podcast-production agent keeps draft show notes in `/mnt/memory/drafts/`, a folder the developer picked because it looked like lasting storage. The agent's `write` calls there are refused. A `bash` workaround that creates the files anyway appears to succeed, but the drafts never show up in any store.

In a self-hosted sandbox for Claude Managed Agents (beta), only the directories belonging to attached memory stores are synced. A memory store is mounted at its own `mount_path`, such as `/mnt/memory/user-preferences/`. Every other path under `/mnt/memory/` is off limits as scratch space: the worker's file tools decline to write there, and whatever a shell command leaves there is never synced to a store.

Notes that must persist belong inside the directory of a store attached to the session. Throwaway drafts fit the agent's working directory, where the same file tools operate.